A film studio's subtitle-checking agent makes many tool calls per episode and relies on prompt caching to keep repeated prompts cheap. Its developer wants Claude Opus 5.6 to know how many tokens the job has left and wonders whether the Python client must report the figure on each call.

With a task budget, the server does that. The feature is an advisory token allowance for a full agentic loop, in beta on the Messages API with a supported model and the `task-budgets-2026-03-13` header. The developer sets the budget once on the initial request and leaves the value unchanged:

```python
output_config = {"task_budget": {"type": "tokens", "total": 80000}}
```

Claude Opus 5.6 self-regulates against a countdown marker that the server injects on each request. That marker does not match across requests. Mutating the budget client-side invalidates cached prefixes that contain it. A client that compacts history itself passes `remaining`, updated only when history is replaced.